**`email_address` and `name` on a `user_actor` in Get Cost By Dimension**

`email_address` on a `user_actor` in the Claude API's beta endpoint `GET /v1/organizations/analytics/cost` is the user's current address, including for most former members. It is null for deleted accounts and system-minted service accounts, and it can be withheld for a former member. `name` is the current full name. It reads `"Deleted User"` for a deleted account, or for a former member when the organization hides removed users' names. Otherwise it is null if the user has not set one or `email_address` is withheld.